**Q: I figured "Allow package managers" in Claude Code cloud environments just meant npm and pip. I work in PHP, Flutter and Elixir. Am I out of luck?**

The checkbox covers far more than npm and pip. When **Allow package managers** is checked under **Limited** network access, as in a new environment, cloud sessions can reach packagist.org (PHP Composer), pub.dev (Dart/Flutter) and hex.pm (Elixir/Erlang). The same default allowlist includes nuget.org for .NET NuGet, cpan.org and metacpan.org for Perl, cocoapods.org for iOS/macOS, hackage.haskell.org and swift.org. Linux distribution domains are there as well, among them `*.ubuntu.com`, launchpad.net and `*.nixos.org`. An organization with the unified HIPAA configuration applied should check that configuration's network access rules for its reachable domains.